**What local OpenSSL checks can't tell you about an MCP tunnel**

OpenSSL checks of a self-issued server certificate look only at files on your machine, so they can't show what a Claude Enterprise MCP tunnel currently trusts. The certificate authority (CA) might never have been added, in which case you add it. It might be revoked or expired, in which case you replace it. Unless you added the CA earlier in this same task, begin by asking an Owner to find its fingerprint on the tunnel's page, under **Certificates**.